Mid-conversation system messages, meaning `{"role": "system", ...}` entries in the Claude API `messages` list, require no beta header. In the Anthropic Python SDK they are sent with the regular `client.messages.create` method. The condition that does apply concerns the model: `MODEL_ID` below has to name one that supports the feature.

```python
response = client.messages.create(
    model=MODEL_ID,
    max_tokens=16000,
    messages=[
        {"role": "user", "content": "How do I read a JSON file?"},
        {"role": "system", "content": "Terse mode enabled - keep responses under 40 words."},
    ],
)
```